**What write access does my team need on the EFS bucket?**

*I'm deciding what our engineers may do in the bucket behind Enterprise Frontier Safeguards. Some want to rename objects and drop in notes.*

Turn both requests down. In customer-owned storage for Enterprise Frontier Safeguards (EFS, in beta), your team may make exactly one kind of change: writing its response files. Even that applies only if the bucket receives Safety Cases, which people at your organization review as part of EFS. A bucket that gets no Safety Cases should see no writes from your side at all.

Nothing else should be written to the bucket, so notes belong elsewhere. Leave the rest of its contents as they are, which rules out renaming objects too.